Priya, a data engineer, uses an Ubuntu 22.04 workstation and wants to find out whether it can host the virtual machine that Claude Desktop on third-party (3P) runs for tasks. Linux support is in beta. She has downloaded a test file and, out of habit, is about to launch it with root rights.

That file is the Claude Desktop readiness check, and on Linux it runs without `sudo`. Priya opens a terminal, changes to the folder that holds the download, and enters:

```bash
chmod +x cowork-readiness-check && ./cowork-readiness-check
```

A ready device prints `Result: SUPPORTED`. On Linux the check verifies the CPU architecture and the packages and device access that the virtual machine needs. It does not verify the distribution or its version, so Priya confirms for herself that she is on Ubuntu 22.04 or later, or Debian 12 or later.